A wholesale coffee roaster's account rep has a buyer who has agreed on price but has not signed. She fears that a cleanup tool will move the deal forward in the pipeline too early. The worked example for crm-autopilot, a skill in Anthropic's Small Business plugin, treats the deal stage, meaning the deal's pipeline position in HubSpot, as flag-only: it is reported on and left unchanged.

In that made-up scenario the stage is "Proposal Sent." No email, meeting or note suggests that it has moved, because the customer said they would sign only after a legal review wrapped up. The review list marks the item "Flag only — no change" and leaves it out of the items offered for approval. The closing report repeats the finding: "Deal stage was flagged as consistent with reality — no change needed."